**Flushing a queue loses good answers**

A beekeeping supplier's app buffers shipping quotes for an agent and flushes them together every few seconds. Now and then a flush returns 400 and several requests go unanswered.

The quotes are custom tool results for threads of a workflow run in Claude Managed Agents (beta), an agent-written program running many agents. The server refuses a whole request when it refuses any one of its events. A result for a thread that the server has already archived can return 400, taking the valid results in that request with it. Send one result per request. In this Python SDK code, `ready` is the app's list of call IDs and quotes:

```python
for call_id, quote in ready:
    try:
        client.beta.sessions.events.send(
            session_id,
            events=[{
                "type": "user.custom_tool_result",
                "custom_tool_use_id": call_id,
                "content": [{"type": "text", "text": quote}],
            }],
        )
    except anthropic.BadRequestError as error:
        print(f"Refused: {error.message}")
```

Drop a refused result if its thread's status is `terminated`.